Kenji is the only infrastructure person at a small game studio. His identity provider (IdP) wants a certificate for the Claude apps gateway's app registration, and he has never made one.

For the gateway's certificate client authentication (`oidc.token_endpoint_auth_method: private_key_jwt`, which requires Claude Code v2.1.284 or later on the gateway server), one command produces a suitable key and a self-signed certificate valid for one year:

```bash
openssl req -x509 -newkey rsa:2048 -nodes -keyout idp-client.key -out idp-client.crt -days 365 -subj "/CN=claude-gateway"
```

It writes `idp-client.key` and `idp-client.crt` to the current directory. Kenji copies or mounts both files where the gateway can read them, for example in `/etc/gateway/`. The IdP receives only one of the two: he uploads the certificate, `idp-client.crt`, to the gateway's app registration and does not upload the private key.